# Model IDs across inference providers in self-hosted Claude Managed Agents

A self-hosted Claude Managed Agents server sends each model call to an inference provider, which the setting `inference.provider` (`CMA_INFERENCE__PROVIDER`) selects. The server uses `anthropic` unless told otherwise, and the other choices are `bedrock`, `vertex`, `foundry`, and `gateway`. A cloud provider may expect an ID that differs from the model ID an agent names, so several settings govern how IDs are formed and found.

**The prefix.** On `bedrock` alone, the server places fixed text in front of each model ID. That text is `inference.model_id_prefix` (`CMA_INFERENCE__MODEL_ID_PREFIX`), and its default depends on which Amazon Bedrock API carries the calls.

| `inference.api` | Default prefix | What the server's AWS role needs |
| --- | --- | --- |
| `invoke_model` (default) | `us.anthropic.` | `bedrock:InvokeModel` and `bedrock:InvokeModelWithResponseStream` |
| `messages` | `anthropic.` | `bedrock-mantle:CreateInference` instead of those two |

The `messages` value of `inference.api` (`CMA_INFERENCE__API`, also limited to `bedrock`) refers to the Claude in Amazon Bedrock (`bedrock-mantle`) endpoint.

**The override map.** `inference.model_id_overrides` pairs a model ID with the exact ID that the provider expects. It works with `bedrock`, `vertex`, and `foundry`, and for `foundry` the mapped ID is a deployment name. It has no environment variable, so it lives only in the YAML settings file.

```yaml
inference:
  provider: bedrock
  model_id_overrides:
    "<model-id>": "<exact-id-the-provider-expects>"
```

**Model discovery.** A model can come out after the server's own release. With `inference.list_models` (`CMA_INFERENCE__LIST_MODELS`), the server reads Amazon Bedrock's lists of Claude models, and those lists let agents use such a model. The setting is `true` by default and applies only to `bedrock`.